# Decision guide: `uint32_t` or `AudioType`?

Two Zoom Windows SDK build failures share some of their messages. The Windows build-errors guide in the Zoom plugin for Claude lists "C3646: 'GetAudioJoinType': unknown override specifier" and "C2059: syntax error: ')'" under both, and both involve line 139 of `meeting_participants_ctrl_interface.h`. The remaining symptoms help tell them apart.

**If the output contains "C2061: syntax error: identifier 'uint32_t'" and C2238,** the symptoms match the missing integer type. SDK headers use `uint32_t` but leave out `<cstdint>`, which defines it. Besides line 139 of `meeting_service_components/meeting_participants_ctrl_interface.h`, these errors occur at lines 57 and 65 of `rawdata/rawdata_renderer_interface.h`. The remedy is to place `<cstdint>` directly after `<windows.h>` and before the SDK headers:

```cpp
// YourListener.h
#pragma once
#include <windows.h>
#include <cstdint>  // CRITICAL: Must come before SDK headers!
#include <auth_service_interface.h>
```

The line is required in every `.h` file that includes SDK headers, and in `main.cpp` or any `.cpp` file that includes them directly.

**If C3646 and C2059 appear when the participants header is included,** check for the missing enum. That header uses `AudioType` without including `meeting_audio_interface.h`, the file that defines it. This order causes errors:

```cpp
#include <meeting_service_components/meeting_participants_ctrl_interface.h>
#include <meeting_service_components/meeting_audio_interface.h>
```

Swapping the two lines is the guide's fix, so that `meeting_audio_interface.h` is included before `meeting_participants_ctrl_interface.h`.